Where a job application is completed depends on where the job is hosted. If the posting is hosted on a company's own website, the applicant finishes applying there. Otherwise the applicant applies directly in the chat with Claude, after signing in to an existing ZipRecruiter account or creating a new one. This is how applying works in the ZipRecruiter plugin for Claude.